**What comes back after I update a work item?**

*I'm new to self-hosted environments. I figured a metadata update would just return an empty success or maybe echo my metadata. What do I actually get?*

You get the work resource itself. The Claude API's beta Update Work Item endpoint, `POST /v1/environments/{environment_id}/work/{work_id}`, returns a `BetaSelfHostedWork` object. That type represents a unit of work in a self-hosted environment, which is the thing an environment worker polls for and executes in a self-hosted sandbox.

So the response is more than a copy of your patch. In the example 200 response, `metadata` sits next to fields such as `id`, `environment_id` and `state`, and the object's `type` is `"work"`.